If a nightly job runs under a service account and an engineer wants its Claude token usage and cost shown apart from what people used, the report has to know who was behind each request. From October 29, 2026, that user or service account was a dimension for filtering and grouping, alongside others such as API key, workspace and model. The data came from `/v1/organizations/analytics/cost` and `/v1/organizations/analytics/usage`, which make up the Usage and Cost Analytics API. It was released in beta (header `analytics-usage-cost-2026-08-24`) for Claude Enterprise and Claude Console organizations.